Slack channels that aren't set up for Claude Tag hold no stored settings, so each one follows its workspace. The Claude Tag API (beta, Claude Enterprise organizations only) leaves such channels out of its lists. During an audit, the workspace's settings stand in for them: call List Slack Workspaces with `include_inherited` set to `true`, and use the settings of the channel's workspace. One caution applies in an Enterprise Grid, where a channel shared across workspaces can behave differently from what the API returns.